A managing partner reviewing time sheets sees that her arbitration team spends whole afternoons tracking down precedents. She would like that time to shrink, but she is unwilling to accept faster research if it means wrong answers in a filing.

One vendor addresses both halves of her concern directly. In its Claude marketplace listing for Jus AI by Jus Mundi (Light Mode), Jus Mundi writes: "Transform research from hours to minutes without sacrificing the accuracy your practice demands." The statement is Jus Mundi's claim about its own product, made for the Light AI mode that it describes as built for speed. The partner can act on it by adding the listing to Claude through "Add to Claude" on claude.com, which gives her team the single tool it provides, `legal_research`.